When Anthropic has verified the identity of a plugin's developer, the Claude marketplace on claude.com shows this through a developer tier called Verified. What the label reports is the confirmed identity of whoever made the plugin. One plugin that carries this tier is Databases on AWS, whose listing covers schema design, query execution, migrations and database selection for the AWS database portfolio.